**We're moving from the Messages API to Claude Managed Agents. I heard some web fetch options don't carry over, so do we lose our content size cap?**

You keep it. On Claude Managed Agents, web fetch is part of the agent toolset, and the toolset's `web_fetch` entry accepts `max_content_tokens`, the parameter that limits how much fetched content goes into the context. Set it on that entry instead of on a tool in a request's `tools` array.

What you heard is true of other options: web fetch on Managed Agents is on by default but comes without `max_uses`, `citations` or `cache_control`. As for `max_content_tokens` itself, the limit is approximate and covers text content, not binary content such as PDFs.